**Q: Which headers and which environment settings does the commerce-agents Managed Agents merchant quick start use?**

Along with the content type and API key, the quick start in anthropics/commerce-agents sends `anthropic-version: 2023-06-01` and `anthropic-beta: managed-agents-2026-04-01`. It creates the environment at `/v1/environments` with a `cloud` config. Networking is `"type": "limited"`, with `"allow_mcp_servers": true` and the host of your MCP server listed in `allowed_hosts`:

```bash
H=(-H "content-type: application/json" -H "x-api-key: $ANTHROPIC_API_KEY"
   -H "anthropic-version: 2023-06-01" -H "anthropic-beta: managed-agents-2026-04-01")
curl -sS https://api.anthropic.com/v1/environments "${H[@]}" -d '{"name": "back-office",
  "config": {"type": "cloud", "networking": {"type": "limited", "allow_mcp_servers": true,
             "allowed_hosts": ["<YOUR_HOST>"]}}}'
```